`getMeetingWithRetry`, the sample REST retry function in the partner-built Zoom plugin for Claude, treats HTTP 429 and HTTP 401 differently. On a 429 rate-limit response, it waits the number of seconds in the `retry-after` header, or 1 second if the header is absent, and then retries. On a 401, it calls `refreshAccessToken()` and retries, but only when `attempt` is below `maxRetries`.

```javascript
if (error.response?.status === 429) {
  // Rate limited - wait and retry
  const retryAfter = error.response.headers['retry-after'] || 1;
  await new Promise(r => setTimeout(r, retryAfter * 1000));
  continue;
}
if (error.response?.status === 401 && attempt < maxRetries) {
  // Token expired - refresh and retry
  await refreshAccessToken();
  continue;
}
```